**Lab exercise: comparing two models on one system prompt**

*Goal.* Use the agent builder in the Claude Console, a beta visual interface for Claude Managed Agents, to see how a change of model affects an agent whose other settings stay fixed.

*Setup.* The builder steps through model and system prompt, MCP servers, tools, and skills. This exercise varies only the model. Write a short prompt in the full-width editor and leave it unchanged.

*Choose two models.* Any pair from the supported set will do. The IDs are grouped here by version number:

- Versions 5 through 5-6: claude-fable-5-2, claude-mythos-5-2, claude-fable-5-1, claude-mythos-5-1, claude-fable-5, claude-mythos-5, claude-opus-5-6, claude-opus-5-5, claude-opus-5, claude-sonnet-5-6, claude-sonnet-5-5, claude-sonnet-5, claude-haiku-5-5
- Versions 4-5 through 4-8: claude-opus-4-8, claude-opus-4-7, claude-opus-4-6, claude-sonnet-4-6, claude-haiku-4-5-20251001, claude-opus-4-5-20251101
- Preview: claude-mythos-preview

*Run.* Pick the first model, then begin a test session with the inline session runner on the same page. Send three messages and note what appears in the event stream. Repeat with the second model and the same three messages. No quicker route exists for confirming that a prompt and a set of tools yield the behavior you expect.

*Know what is stored.* A session is a stateful resource whose transcript remains until you delete it. Zero data retention (ZDR) is not available for Managed Agents on `/v1/agents`, `/v1/sessions` or `/v1/environments`, apart from self-hosted Managed Agents under Legacy ZDR.

*Report.* Record both model IDs exactly, along with the differences you observed in the two event streams.